**Watching the primary thread and two subagents at once**

Live text from a primary thread and two subagents in a Claude Managed Agents (beta) multiagent session takes three connections. The session-level stream covers the primary thread and nothing more, since child-thread previews are never copied onto it. Each connection is limited to previews of the thread it reads. The remaining two connections are therefore the subagents' session thread streams, each opted in through `event_deltas[]`.